# Find the gap: an exercise with the Anthropic Java SDK

The Maven project below is meant to send one message to the Claude API and later use the client-side MCP helpers. It has four faults. Spot them, then compare with the answers.

```xml
<dependency>
    <groupId>com.anthropic</groupId>
    <artifactId>anthropic-java-mcp</artifactId>
    <version>3.27.0</version>
</dependency>
```

```java
AnthropicClient client = AnthropicOkHttpClient.fromEnv();

MessageCreateParams params = MessageCreateParams.builder()
    .maxTokens(1024L)
    .addUserMessage("Suggest a name for a sailing club.")
    .model(Model.CLAUDE_OPUS_5_6);

message.content().forEach(contentBlock -> IO.println(contentBlock.text()));
```

**Answer 1: a dependency is missing.** The MCP helpers take two Maven entries under `com.anthropic`. Add `anthropic-java` at the same version, 3.27.0. A different add-on would be declared the same way, with its artifact name in place of `anthropic-java-mcp`.

**Answer 2: the chain never finishes.** The builder sets the token limit, the user turn and the `Model` constant correctly, but the `MessageCreateParams` object is produced only by a final `.build()`.

**Answer 3: nothing is sent.** A basic call has four steps: make the client, build the parameters, send them, read the content. Step three is absent, so `message` is never defined.

**Answer 4: the text is not unwrapped.** `contentBlock.text()` is the step that reaches a text block when one exists, so it is followed by `ifPresent`. The printable words come from a second `text()` call on that text block.

The corrected Java:

```java
AnthropicClient client = AnthropicOkHttpClient.fromEnv();

MessageCreateParams params = MessageCreateParams.builder()
    .maxTokens(1024L)
    .addUserMessage("Suggest a name for a sailing club.")
    .model(Model.CLAUDE_OPUS_5_6)
    .build();

Message message = client.messages().create(params);

message.content().forEach(contentBlock ->
    contentBlock.text().ifPresent(textBlock -> IO.println(textBlock.text())));
```

On a JDK earlier than 25, print with `System.out.println(...)` and place these statements inside `public static void main(String[] args)` in a class.